**Q: A coworker left and I got their finance workbook. I'm scared to touch it. Is there a Claude walkthrough for this?**

Yes. Claude Academy has a 15-minute Finance use case called "Understand and extend an inherited spreadsheet." It shows how to have Claude explain the formulas and structure already in the file, then add new data without breaking the original logic.

Your caution makes sense, because handed-down workbooks hide complexity. Formulas depend on other formulas, assumptions sit scattered across tabs, and calculations cascade in ways nobody wrote down. The use case tackles these in order: Claude first helps you understand how the model works, and only then extends it.